There is no need to watch a browser task while Claude carries it out. Moving to another tab does not stop the work, which goes on for as long as Chrome remains open. To find out when the job has finished, or when Claude is waiting for permission, the user turns on notifications. This persistent work across tabs is a feature of Claude in Chrome, the Chrome extension available on paid plans.